The final question from a heating-repair dispatch agent gets its answer, the technician's arrival window, and the agent immediately reports that it is out of retries. Scheduling work is still listed as open, so the dispatcher expects it to pick up later.

It won't. The product uses Claude Managed Agents (beta, header `managed-agents-2026-04-01`) with async tools, where that work is a set of scripts making calls. The answer covered the last call that waited on the developer, and an `exhausted` error from outside a model request (a `session.error` event whose `retry_status` has the type `exhausted`) came as the thread started to run again.

The idle event then has `retries_exhausted` even though scripts are open. When the thread next runs, the server ends all of them and closes their open calls with `is_error` set to `true`. The app should plan for that work to be redone.